**New to this. When an agent in the openshell-policy setup asks for more network access, who actually says yes or no? Is it always Claude?**

Not always. In the openshell-policy reference for Claude Managed Agents (anthropics/claude-quickstarts), such a request is a proposal, and the decider is `agentpolicy grow`, the reviewer service that runs on the sandbox host and decides each pending proposal. A reviewer agent can add a judgement step, but that step is optional. The reviewer agent is a Managed Agents session with no worker and a single custom tool, `decide`. Both `grow` and the Claude reviewer serve the Discover phase, when proposals are on in staging to work out what an agent needs.